Two million pull requests reviewed each week, for a base of more than 15,000 customers: those were the figures Anthropic reported on May 27, 2026, for an AI code review platform built with the Claude Platform and Claude Code. The company behind those numbers is CodeRabbit, which dates from 2023 and whose founder, Harjot Gill, serves as its CEO.